**Q: When a person taps "Continue with Claude" on my connector, does Anthropic create the account in my system for me?**

No, your side creates it. In the connector flow of signing in with Claude, which is in beta, the work falls to your connector's authorization server, meaning the component that handles the connector's login. After the person chooses **Continue with Claude**, that server signs them in with Claude and creates their account. The person is then returned to Claude, where the connector is already connected. For any of this to start, the dialog box must be on for your listing, and it stays off until you ask Anthropic to enable it.